When a single Claude API request carries an API key together with a customer's OAuth access token, the key is the credential that counts. Some clients can produce such requests in a process where `ANTHROPIC_API_KEY` is set beside a token from Linked billing, the Claude Platform OAuth beta feature that gives each linked customer a token billing only that customer. One group of endpoints differs: a request with both credentials can be refused on the Models endpoints.